**Must I reshuffle my eval output into `.claude/hillclimb/<flow>/` before I can get a hillclimb `report.html`? I'd rather leave the files where they are.**

Leave them in place. When data isn't laid out like `.claude/hillclimb/<flow>/`, there are two steps. First, write a function that reads whatever you have and returns a dict matching the hillclimb state schema (v2), including the required `metrics`, `variants` (baseline first) and `examples`. Second, hand that dict straight to the renderer:

```
render.render(state)
```

The `build-report.mjs` script makes this call in a one-liner, which is a handy model to follow.